A developer who calls the Messages API through Amazon Bedrock (as distinct from the bedrock-runtime platform entry) and wants faster, cheaper replies can lower token spending on a specific group of models. That group has three Sonnet and Haiku models (Claude Sonnet 5.5, Claude Sonnet 5, Claude Haiku 5.5), four Opus models (Claude Opus 5.5, 5, 4.8 and 4.7), Claude Fable 5.1 and Claude Fable 5, and Claude Mythos 5.1 and Claude Mythos 5. The control that does this is the effort parameter, passed in `output_config.effort`.